**Can you show me what back-and-forth with an AI looks like when I'm trying to settle on a research question?**

The Claude Academy course AI Fluency for Scientists (beta) gives a five-turn example. You notice a gap or a surprising result. The AI suggests possible explanations. You drop the weak ones and add what only you know. The AI argues against your favorite. Finally, you choose the question worth pursuing. The scientist takes the first, middle and last turns, and the AI takes the two in between. Treat the sequence as an illustration: the course cites Anthropic's report on how researchers use Claude for its session percentages, but these turns are examples and not data from that report.